# On-call runbook: a Claude Fable 5 job has gone quiet

Both behaviors below are rare and appear deep into long sessions. Read the model's last message first, then follow the matching branch.

## Branch 1: the last message announces a step or asks permission

Claude Fable 5 may have written something like "I'll now run X" without issuing the tool call, or asked for approval although it had enough to proceed.

- **Now:** reply "continue" or "go ahead and do it end to end". Either suffices.
- **Afterward:** add a checkpoint instruction, meaning prompt text that defines when a pause is appropriate, such as before a destructive or irreversible action, at a real scope change, or when only the user can supply an input.
- **If the job is an autonomous pipeline:** add a system reminder. The suggested one opens:

```text
You are operating autonomously. The user is not watching in real time and cannot answer questions mid-task, so asking "Want me to…?" or "Shall I…?" will block the work. For reversible actions that follow from the original request, proceed without asking.
```

That permission is limited to reversible actions that follow from the original request.

## Branch 2: the last message proposes a new session or a handoff

In very long sessions, Claude Fable 5 occasionally suggests starting over, offers to summarize and hand off, or trims its own work. Check whether the harness (the code that runs the agent loop) shows the model a remaining-token countdown, which is the most common trigger.

- **Preferred fix:** stop surfacing explicit context-budget counts to the model.
- **If the count must stay visible:** add this reassurance to the prompt.

```text
You have ample context remaining. Do not stop, summarize, or suggest a new session on account of context limits. Continue the work.
```